An automation project on Amazon Bedrock may want Claude to work with a shell, a browser, a computer, a text editor, or memory. Each need has a supported tool on the `bedrock-mantle` endpoint: the Bash tool, Browser use tool, Computer use tool, Text editor tool, and Memory tool. A design that calls for programmatic tool calling will not work there. The same is true of code execution, web search, web fetch, and advisor, the group known as server-side tools.